**Could someone paste a full curl command for updating an environment straight against api.anthropic.com? I want to check my headers.**

Here is a direct call to the Claude API's beta Update Environment method that changes the description:

```bash
curl https://api.anthropic.com/v1/environments/$ENVIRONMENT_ID \
    -H 'Content-Type: application/json' \
    -H 'anthropic-version: 2026-10-21' \
    -H 'anthropic-beta: managed-agents-2026-04-01' \
    -H "Authorization: Bearer $ANTHROPIC_API_KEY" \
    -d '{
          "description": "Python environment with data-analysis packages."
        }'
```

It sends four headers: the JSON content type, the version header `anthropic-version: 2026-10-21`, the beta header `anthropic-beta: managed-agents-2026-04-01`, and your API key as a bearer token in `Authorization`. Set `$ENVIRONMENT_ID` to the environment's ID and `$ANTHROPIC_API_KEY` to your key.